`tool_use` and `pause_turn` are the tool-related values of `stop_reason` in the Claude Messages API. With `tool_use`, Claude is calling a tool: run it and return the result. A server tool call that still lacks its result block completes in a later response. With `pause_turn`, a server-tool loop has reached its iteration limit: send the assistant content back so that it continues. Requests that enable Resumable Messages (beta) follow that feature's steps for both values.